**Who answers questions about EFS retention on Bedrock during the beta?**

*Our Bedrock setup seems to handle retention a bit differently from what Anthropic describes for Enterprise Frontier Safeguards. Did we break something, and who do I ask?*

Take it to AWS. A mismatch doesn't have to mean a mistake, because while Enterprise Frontier Safeguards (EFS) on Amazon Bedrock is in beta, data retention and some controls there can depart from what Anthropic's EFS guide says. AWS provides the details on those differences. One cause is worth ruling out first: if your own Amazon S3 bucket isn't connected yet, Bedrock stores copies of prompts and responses in AWS-managed storage, and EFS isn't live even when it shows as `enabled`.